**Q: My chat wrapper always ends `messages` with a user turn before calling the Claude API. For a paused web search, what filler text should that turn contain?**

None: skip the user turn in this case. When a server-side tool such as web search or code execution leaves a response at `stop_reason: "pause_turn"`, the request that resumes it should end with that paused response, appended unchanged as an assistant message. The API looks at the trailing `server_tool_use` block in it, recognizes a turn in progress, and resumes automatically.

Do not add an extra user message such as "Continue." to nudge it along. Give your wrapper a path that appends the assistant content and sends the request again with nothing after it.